**Azure MCP Server follows the published MCP spec, right?**

Yes, that is what its Claude marketplace listing says. The listing on claude.com states that the Azure MCP Server implements the MCP specification, the Model Context Protocol specification published at modelcontextprotocol.io. It gives the purpose as creating "a seamless connection between AI agents and Azure services." The word "seamless" is the listing's own characterization. The plugin, which can be added to Claude, is described there as providing MCP integration and tooling for Azure, and implementing that specification is how it links agents to Azure services.